To launch Claude in its dispatch channels, a moving company's developer sends one long list of plugins and receives `503`. His fallback sends five plugins at a time, and only the last five remain afterward.

He is updating a Claude Tag Bundle through the Claude Tag API, a beta restricted to Claude Enterprise organizations. Splitting was the right idea, but each plugins request replaces the list. Every smaller request must hold the current list plus a few more plugins.

The original `503` also deserved a read first. On plugins, it means that Anthropic couldn't read the list or complete a check, and the change might have been stored anyway. After such a failure, he should read the plugin list again and retry only if the change is still needed. Those retries use exponential backoff and stop after a limited number, since some causes last.